**`/terminal-setup` for garbled text in editor terminals**

The Claude Code command `/terminal-setup` sets `terminal.integrated.gpuAcceleration` to `"off"`, among other settings it writes. Use it when Claude Code runs in the integrated terminal of VS Code, Cursor, or Devin Desktop and characters appear as boxes, smears, or the wrong glyphs. The terminal's GPU renderer is the likely cause of that corruption. As an alternative, change the setting by hand in your editor settings and reload the window.